"I've started the security scan. It will take a few minutes." That was the whole reply from `claude-opus-5-6` in a cloud auditing chatbot, with no tool call attached. The chatbot's loop treated the reply as the end of the task, so the scan's findings never reached the conversation.

With async tools on the Claude Messages API, such a reply is normal and doesn't end the work. After receiving a `tool_result` with `status: "running"`, Claude may have something to tell the user, so it says it and calls no tool, not even the wait tool. The scan call stays running until its final result is in `messages`.

The application keeps track of the scan and, when it finishes, sends the result in a new `user` message:

```json
{ "role": "user", "content": [
  { "type": "tool_result", "tool_use_id": "toolu_01", "content": "Scan complete: 2 open ports found." }
] }
```